`new ObjectMapper().readTree(json)` turns the result of a raw-schema structured outputs request into a Jackson `JsonNode` when using the Claude Java SDK. Structured outputs make Claude's response follow a JSON schema sent with the request. The `json` string comes from the response's first text block, extracted with a stream over `.content()`. In this code, `createParams` is the `MessageCreateParams` that carries the schema.

```java
String json = client.messages().create(createParams).content().stream()
    .flatMap(contentBlock -> contentBlock.text().stream())
    .findFirst()
    .orElseThrow()
    .text();

JsonNode contact = new ObjectMapper().readTree(json);
IO.println(contact);
```